Kwame manages partnerships at a small software vendor. Someone on his team apparently asked for Verified status in the Claude directory, and someone may have appealed a decision, but his spreadsheet of such requests is out of date.

The Compliance API keeps the record. GET `/v1/compliance/activities` returns a `claude_directory_case_created` activity whenever a member of the organization opens a case in the Claude directory, such as a request for Verified status or an appeal of a directory decision. Filtering `activity_types[]` to that type gives Kwame the list. Each activity carries an `actor`, a `case_id` that identifies the opened case (for example "dcas_01HX..."), and a `case_type` that says what the case asks for. The `case_type` is one of `appeal`, `oauth_app_review`, `unspecified`, `upload_hosts_request` or `verified_request`.